**When Claude Code keeps missing a `CLAUDE.md` instruction**

An instruction that is present in `CLAUDE.md` yet repeatedly ignored points to one of two problems, and stronger wording such as IMPORTANT is unlikely to solve either. First look at length, because a line can get lost in a file that has grown too long. Then ask whether the instruction must hold every single time. Claude decides how to act on text it reads, so `CLAUDE.md` offers no guarantee. A rule without exceptions should move to a mechanism that Claude Code enforces, namely a hook.